The `extend/` directory of Anthropic's Agent SDK workshop repository, anthropics/agent-sdk-workshop, is a collection of recipes for adding your own components to the repo. It is aimed at two groups: participants who finish the workshop early, and anyone who wants to keep building once the workshop is over. Its recipes cover adding a tool, adding a sub-agent, creating a new breakout, replacing mock JSON with a real API call, producing machine-readable JSON output, and finding ideas for what to build.